A Java batch job writes product descriptions for a furniture catalog, handing each Claude API response through several processing steps. To catch malformed responses early, its author wrote a helper that reads every field once, right after the call.

The helper exists because the Anthropic Java SDK, by default, throws `AnthropicInvalidDataException` for a wrongly typed response property only when that property is directly accessed. The SDK has a method for the early check: calling `validate()` on the response checks upfront that it is completely well-typed. It chains onto the request, and the result is assigned to a `Message` as usual:

```java
import com.anthropic.models.messages.Message;

Message message = client.messages().create(params).validate();
```

`client` is the job's `AnthropicClient`, and `params` is the `MessageCreateParams` for one description. This line replaces the hand-written helper at that call site.